Before a trade-show demo, an engineer on a live-auction commentary tool added an extra setting to some Claude API requests and never took it out. Months later, a colleague doing a cost review skims past the line as harmless configuration.

That line may be a price modifier, a request parameter that changes the rate at which the request is billed. Setting `speed` or `inference_geo` on a Claude API request puts it at a premium over the standard rate. The list does not necessarily end with those two, because other parameters may carry a premium as well.

The reviewer should list each request path that sets `speed`, `inference_geo` or a similar parameter, then look up the rates on Anthropic's Pricing page. This has to be done by reading the request code, since the token counts alone do not show the premium.